Hannah is a technical writer preparing an internal cheat sheet of the plugins her colleagues use with Claude. While copying out one plugin's tool names, she notices that a few begin with the company's name and two hyphens, and she wants to be sure that she has all of them and has not introduced a typo.

The plugin is Apify, listed in the Claude marketplace as a way to extract data from websites. Four of its tools carry the `apify--` prefix:

```
apify--rag-web-browser
apify--screenshot-url
apify--web-fetch
apify--website-content-crawler
```

The double hyphen is part of each name as listed, so Hannah keeps it. Two other tools in the plugin, `search-apify-docs` and `fetch-apify-docs`, have the company's name in the middle with single hyphens, and they do not belong to this group of four.